A game studio runs its chat-moderation workers on Google Kubernetes Engine (GKE) with Workload Identity, and it has clusters in more than one Google Cloud project. The lead developer wants only the nodes in `my-project` to get Claude API access.

Anthropic's Workload Identity Federation lets her express this in the federation rule, which determines whether a Google-signed identity token can be exchanged for a short-lived Claude API access token. One Google issuer covers every Google Cloud surface, so workloads are told apart by rules. On GKE, for tokens requested with `format=full`, she can add a `condition` to the rule's `match` block, with an expression such as:

```text
claims.google.compute_engine.project_id == "my-project"
```

That expression restricts the rule to a single project's nodes. It works alongside the other pins: an exact `claims.sub`, a `claims.email`, and the exact `audience` requested from the metadata server.